Three groups were covered by one Claude deployment in early 2026: customers, engineers and the whole workforce. Customers were served through a conversational AI layer, engineers worked with Claude Code, and Claude Enterprise went to each employee. The company behind this rollout was Smartsheet, whose work management platform counts over 85% of the Fortune 500 among the more than 120,000 organizations that use it.